Finding out the ceiling of Claude Fable 5.2 or Claude Mythos 5.2 calls for a setting under which the model pursues capability and disregards what the tokens cost. The same setting suits an occasional task with no concern for time or token use. For other work it is a poor bargain, since it is slower and more expensive than `xhigh` and frequently adds only a small gain. The setting to hold in reserve this way is the `max` level of Claude Platform's effort parameter.